**I heard `budget_tokens` is on its way out, so I planned to strip it from every request, including our Claude Haiku 4.5 jobs. Is there any case for keeping it?**

Keep it on those Haiku 4.5 jobs. Extended thinking, which sets a fixed thinking budget through `budget_tokens`, is what you use in the Claude API when a model lacks adaptive thinking. Claude Haiku 4.5 and Claude Opus 4.5 are in that position: extended thinking is the only kind they have. Leave `thinking.type` as `"enabled"` with its budget there until you move to a model that supports adaptive thinking. Note that Claude Opus 4.5 is itself deprecated.

Removal makes sense for Claude Opus 4.6 and Claude Sonnet 4.6, where you replace the budget with `"adaptive"` and `output_config.effort`.